Section 6.1.1 of the FDA Clinical Protocol Template, an asset of the clinical-trial-protocol skill in anthropics/healthcare, names a supporting document for certain device trials. In its words: "If a device has not been approved or cleared for the indications the protocol is designed to investigate, then a summary/report of test validation studies should accompany this protocol". The instruction closes the template's list of device information.